**Authorization context for MCP tasks**

An authorization context, as SEP-2663 (created 2026-04-27) uses the term, is what every Model Context Protocol task should be bound to so that clients cannot cancel tasks or retrieve results they shouldn't access. Each server implements the binding according to its own existing permission model. In many cases the binding is not possible. The task ID is then the only line of defense against contamination, and it is unsafe for the server to support `tasks/list` at all.